How can a research assistant on the Claude API move from gathering sources to drafting without losing its prompt cache? It should leave the available tools exactly as they are. The transition can travel as message content, or Claude can call a dedicated tool that records the new mode. Swapping tool sets is the approach to avoid, because the `tools` list renders before `system` and `messages`, at position 0. A tool added, dropped or simply moved to another slot changes the start of the prefix and invalidates everything cached.